**Q: Terminal install for the Champion Kit plugin? And can I test a local copy first?**

The Champion Kit plugin for Claude Code is listed in the `claude-plugins-official` marketplace. From a terminal, run:

```bash
claude plugin install champion-kit@claude-plugins-official
```

Inside a session, you can instead run `/plugin install champion-kit@claude-plugins-official`, or browse for the plugin in `/plugin > Discover`. Once it's installed, start a new session and type `/champion-kit:` to get to the commands.

Trying a local copy needs no installation. Point Claude Code at the plugin folder when you launch it:

```bash
claude --plugin-dir ./champion-kit
```